A vintage record store captions its catalog through message batches on the Claude API. The owner asks for a complete list of batch IDs, and the Go developer starts sketching nested loops to track pages by hand.

The Anthropic Go SDK offers `.ListAutoPaging()` methods, which return an iterator that requests further pages whenever it needs them:

```go
iter := client.Messages.Batches.ListAutoPaging(ctx, anthropic.MessageBatchListParams{
	Limit: anthropic.Int(20),
})
for iter.Next() {
	batch := iter.Current()
	fmt.Println(batch.ID)
}
if err := iter.Err(); err != nil {
	panic(err.Error())
}
```

`iter.Next()` moves forward and `iter.Current()` returns the item at that position, across all pages. Errors are reported through `iter.Err()`, so check it after the loop before treating the list as complete.